A freelance developer, Tomasz, is adding video calls to a client's property management portal. The client has said that tenants already know how Zoom looks in a browser and that the meeting screen should look the same. Nobody has asked for a custom design. Tomasz needs to decide which way to embed the meeting.

The Client View (Basic) example in the Zoom plugin for Claude, part of the `anthropics/knowledge-work-plugins` repository, points him to Client View in the Zoom Meeting SDK for the web. According to that example, Client View is the choice under two conditions. The first is wanting the classic Zoom Web Client look. The second is being OK with callback-style APIs and less UI customization.

The client's request meets the first condition. Tomasz should confirm the second: that he accepts writing against callbacks, and that the client accepts less control over the interface.